**Q: I'm porting the Zoom plugin's YUV420-to-RGB loop and got lost in the indexing. For a given pixel, which samples does it read?**

Two indexes are computed for each pixel (x, y) in `convertYUV420ToRGB`, the conversion function in the Zoom plugin's SDK wrappers guide. The luma index, used for the Y plane, is `y * width + x`. The chroma index, shared by the U and V planes, is `(y / 2) * (width / 2) + (x / 2)`. Y is used as read, while U and V each have 128 subtracted before the color conversion.

```cpp
int yIndex = y * width + x;
int uvIndex = (y / 2) * (width / 2) + (x / 2);

int Y = yPlane[yIndex];
int U = uPlane[uvIndex] - 128;
int V = vPlane[uvIndex] - 128;
```